**Q: Two of our old prototypes use Mythos 5 and Mythos 5.1. For the rewrite, I assume the recommended pick for both is just the newest Mythos?**

That holds for one of them. Both earlier Claude Mythos models are still served, `claude-mythos-5-1` (Mythos 5.1, the previous version) and `claude-mythos-5` (Mythos 5, the older version), but neither is preferred for new work, and the preferred choices differ.

Over Mythos 5.1, prefer Claude Mythos 5.2, `claude-mythos-5-2`. That model is for verified organizations only, and an organization that isn't verified uses `claude-fable-5-2` instead. Over Mythos 5, the preferred choice is Claude Fable 5.2, `claude-fable-5-2`. So a verified organization would pick Mythos 5.2 for the 5.1 prototype's rewrite and Fable 5.2 for the other, while an unverified one would use Fable 5.2 for both.